The wait tool, declared as shown below, is what Claude calls on the Messages API when it has nothing else to do or say until a result arrives. Although it belongs to async tools (Claude Opus 4.8 and newer), a call to it can't be async: the application can't give a `wait` call a `tool_result` with `status: "running"`. It leaves the call unanswered while it waits and then sends an ordinary result. Calls to server tools and to tools of the MCP connector are likewise unable to be async.

```json
{ "type": "wait_20261101", "name": "wait" }
```